`xlsx`, `pptx` and `pdf` are the skill IDs of the Anthropic document Skills used in the Claude Cookbook notebook "Claude Skills for financial applications" (October 15, 2025). The ID `xlsx` produces Excel workbooks, `pptx` produces PowerPoint presentations, and `pdf` produces PDF documents. All three are requested in Python with the same type and version values:

```python
[{"type": "anthropic", "skill_id": "xlsx", "version": "latest"}]
[{"type": "anthropic", "skill_id": "pptx", "version": "latest"}]
[{"type": "anthropic", "skill_id": "pdf", "version": "latest"}]
```